The host's `WorktreeRemove` hook runs when a user deletes a Claude Desktop SSH remote session that works in a folder made by the host's `WorktreeCreate` hook. This applies to Claude Desktop 19.28495.1 or later, and the hook can delete that folder. There is an exception for Git: if the folder is a Git worktree with uncommitted changes, Claude Desktop doesn't run the `WorktreeRemove` hook.